One full cache miss is the price of starting from an entirely deferred tool list on the Claude API. It is charged at the first tool defined by value, meaning a tool whose whole definition is sent in a message. Such a request is accepted at all only when `messages` holds a `tool_addition` block and the `inline-tools-2026-09-15` beta header is present; otherwise the response is a 400. Leaving a single tool in `tools` without `defer_loading: true`, a tool search tool for example, is the recommended setup.